# Domain claims and invite requests in the Compliance API activity feed

Claude Platform's Compliance API lists activity for a tenant through `GET /v1/compliance/activities`. The tenant is the caller's parent organization, or the organization itself when it has no parent. Three activity types described here concern people who are on their way into an organization.

**Starting a claim.** A domain capture claim covers personal accounts on verified domains. When one is initiated, the feed records `domain_claim_initiated`. This record is small: its schema lists `type`, `actor`, `id`, `created_at`, `organization_id` and `organization_uuid`. It has no `domain_claim_id` field, so it cannot be joined to later claim records on that key.

**Moving the deadline.** A pending claim has a migration deadline. When Anthropic staff or an automated process moves that date, the feed records `domain_claim_deadline_updated`. This record does name the claim, in `domain_claim_id`, with a value such as `"dclm_01Ab..."`. Its `action` field gives the direction:

| `action` | Meaning |
|---|---|
| `"extended"` | The deadline moved later. |
| `"shortened"` | The deadline moved earlier. |
| `"unspecified"` | The third value that the field allows. |

Two date-time fields hold the dates themselves. `previous_deadline_at` is the deadline before the change, and `deadline_at` is the deadline after it. Both are optional and may be null.

**Asking for an invite.** A member who is not an admin can submit a request to invite a new person to the organization. The feed records that request as `end_user_invite_requested`, and the address of the person to be invited appears in `invitee_email`. The record describes the submission of the request.